**Citations in the Claude API**

Citations is a Claude API feature that lets Claude give detailed source citations when it answers questions about documents. A developer supplies documents with the request and enables citations on them, and Claude's answer comes back with references to the passages that support it. In an application powered by a large language model, these references help users track where a piece of information came from and verify it. The feature is supported on all current Claude models, including `claude-sonnet-5-5`.